**I'm writing outputs for the Claude Tag Slack workspaces data source in Terraform. If `enabled` traces back to a parent channel, I'd guess the field is called something like `parent_channel_id`. Correct?**

No, the field has a different name. In the Anthropic Terraform provider's `anthropic_beta_claude_tag_slack_workspaces` data source, `items.sources.enabled` names the settings level that `enabled` (whether Claude is on) comes from. Its `slack_parent_channel` level holds a read-only String called `slack_channel_id`. The value is the parent channel's identifier, which starts with `slch_`. The full path is `items.sources.enabled.slack_parent_channel.slack_channel_id`. The neighboring `slack_channel` level uses the same field name and prefix, so the enclosing attribute is what marks the identifier as the parent's.